**Q: Reading up on Claude history: was Claude Sonnet 3.7 two models, a fast one and a reasoning one? And could Claude Haiku 3.5 handle images?**

Claude Sonnet 3.7 launched on February 24, 2025 as a single model with two ways of responding. It could produce near-instant responses, or it could show its extended thinking step by step.

Claude Haiku 3.5 gained vision support in that same February 24 release, which enabled it to analyze images. The release also brought a token-efficient tool use implementation, which improved overall performance when using tools with Claude.